A developer at a dental software company wired Claude Code to a database tool on his own laptop. Nobody had to approve it, so he assumes patient records can pass through.

They can't. What he set up is a local MCP server, which a member configures on their own computer to connect Claude to another tool. His Claude Enterprise organization has the HIPAA configuration applied, the setting that brings local Claude Code and Cowork under its Business Associate Agreement (BAA) with Anthropic. Local MCP servers are available without any action from an Owner, but the BAA doesn't cover them, so protected health information (PHI) must be kept out.

Owners should tell members this. An organization that wants local MCP servers off can turn them off with managed settings or the Claude Desktop policy.